An engineer designing cheap classroom science equipment knows her device will never match a research instrument in performance, and she is unsure how to rate it fairly. The Optimization Function Selection skill in Anthropic's bio-research plugin, a guide to choosing the metrics by which a project is evaluated, uses the Foldscope as its invention example and scores it with a custom metric. The X-axis is "good," where the Foldscope earns MEDIUM because it delivers functional microscopy. The Y-axis is "people," where it earns VERY HIGH because it reaches millions of students globally. Following that pattern, the engineer would rate how much good her device does on one axis and how many people it reaches on the other, instead of judging it on performance alone.